**Code review: a cURL script that calls the Claude API from a laptop**

The author signed in with `ant auth login`, where `ant` is the Claude Platform CLI. That command opened a browser, asked on this first sign-in for an organization (the author belongs to two) and then a workspace, and left an access token for that workspace on the laptop. The author then printed the token once and pasted it into the script's header option:

```bash
-H "Authorization: Bearer PASTED_TOKEN"
```

**Comment 1: don't paste the token.** CLI sign-in issues a short-lived access token for one workspace, as Workload Identity Federation and App Attest also do. A pasted copy will expire. These methods leave you with no key to create, copy or rotate, so there is no reason to copy anything by hand.

**Comment 2: fetch it per request.** Put this option on each cURL call:

```bash
-H "Authorization: Bearer $(ant auth print-credentials --access-token)"
```

The substitution runs `ant auth print-credentials` for each request. If the token has expired or is about to, the command renews it first.

**Comment 3: note the recovery step.** Add a comment for teammates saying that a warning about a failed renewal means they should run `ant auth login` again.

**Comment 4: the planned SDK port needs none of this.** The Claude SDKs pick up the stored token by themselves, so a client constructed without arguments uses it. If the port is in Java, create the client with `fromEnv()`.